**Q: "Anyone with the link" is grayed out for my artifact. Claude Enterprise. Why?**

On Team and Enterprise plans, that option is available only when the organization's External sharing setting is on, or when an Owner has allowed that specific artifact individually. Ask an Owner or Primary Owner about it. If your organization has a HIPAA-ready configuration, though, Owners and Primary Owners can't turn it on.

The other two choices on these plans are "Only people invited" and "Anyone at [your organization's name]," so the second one covers sharing with your whole organization. The menu shows "Only you" when you haven't added anyone to the artifact.